A team that added its forward proxy's certificate authority (CA) to the images of a Claude Enterprise MCP tunnel has extra work at upgrade time. The customized images have to be built again on top of the new release, and the install has to be pinned to the digests that result. In the tunnel upgrade sequence this is the second step, "Rebuild any images that you built", which follows release verification.